Formatted output, response filtering and file input in either YAML or JSON are available to anyone who works with the Claude API from a terminal session. One command-line program supplies all three, and it maps each resource of the API to a subcommand of its own. That program is called `ant`, and it is the CLI for the Claude API.